REVIEW.md in anthropics/anthropic-sdk-ruby names several things that reviewers of the Anthropic SDK for Ruby should not report. One is what an application can do to its own process, credentials or telemetry. The repository's own rules add two more: `String#downcase` on a header name as being sensitive to the locale, and a `Data.define` or `Struct.new` that `private_constant` or an `Internal` namespace hides from users.